**Worked example: finishing an upload on Claude's second call**

A user asks Claude to save a PDF with `save_to_folder`, a tool on a connector added from the Connectors Directory. The server uses the experimental MCP extension `io.modelcontextprotocol/files`, which is expected to have breaking changes. It has already returned an upload target and a `requestState` string. Now the second call arrives with the same arguments, plus `requestState` in `params`:

```json
{
  "name": "save_to_folder",
  "arguments": {
    "folderId": "fld_8c1a",
    "file": {
      "id": "file-1",
      "name": "Q3 report.pdf",
      "mimeType": "application/pdf",
      "size": 41204133,
      "digest": {
        "algorithm": "sha-256",
        "value": "uU0nuZNNPgilLlLX2n2r-sSE7-N6U4D6ZVe-_rYh2sU"
      }
    }
  },
  "requestState": "..."
}
```

This call doesn't prove that the bytes arrived, so the server checks in order. First it confirms that it issued the state and that the state is neither expired nor used. Next it compares the tool name, the user, and the arguments with what the state holds, treating arguments as JSON values so that member order and number spelling are ignored. Any failure here returns `-32602`.

If the target could still overwrite the staged PDF, the server copies it to a staging place that is new for this call and that the target can't write, then works from the copy. It confirms arrival with storage and checks for 41204133 bytes. The tool restricts the type, so it inspects the bytes. If the schema requires a digest, it hashes the bytes or compares a SHA-256 that storage computed, because a client value or weaker hash verifies nothing. A failed check returns `isError: true` without running the tool.

After handling repeats if the tool is unsafe to run twice, the server copies the checked file out of staging, runs the tool, and returns the result. If finalizing fails, it returns `isError: true` and doesn't run the tool. Staged bytes stay until `requestState` expires. The response should arrive well within 60 seconds. Past that, Claude can tell the user that it doesn't know whether the tool ran.